# Briefing: Where Each Zoom Cobrowse SDK Credential Is Used

Setting up the Zoom Cobrowse SDK yields four credentials. According to the cobrowse guide in the Zoom plugin for Claude, each has a defined place.

| Credential | Type | Use |
|---|---|---|
| SDK Key | Public | CDN URL and the JWT `app_key` claim |
| SDK Secret | Private | Signing JWTs, server-side only |
| API Key | Private | REST API authentication (optional) |
| API Secret | Private | REST API authentication (optional) |

**In the customer's web page.** The SDK Key forms part of the address from which the SDK is loaded. A `<script type="module">` snippet in the `<head>` creates the `ZoomCobrowseSDK` global with a stub `init` function and fetches `https://us01-zcb.zoom.us/static/resource/sdk/${ZOOM_SDK_KEY}/js/2.13.2` from the CDN.

**In the token payload.** Customers and agents authenticate with JSON Web Tokens (JWTs). The `app_key` field takes the SDK Key, and the guide specifies that it is not the API Key. Five more fields are mandatory alongside it: `role_type` (1 for customer, 2 for agent), the epoch timestamps `iat` for issue and `exp` for expiration, a uniquely identifiable `user_id`, and a `user_name` of up to 80 characters.

**On the token server.** Zoom's official sample, at github.com/zoom/cobrowsesdk-auth-endpoint-sample, is configured with both SDK credentials in a `.env` file:

```bash
ZOOM_SDK_KEY=your_sdk_key_here
ZOOM_SDK_SECRET=your_sdk_secret_here
PORT=4000
```

Getting it running takes four actions: clone the repository, run `npm install`, create that `.env` file, and run `npm start`. The API Key and API Secret do not appear in this file.